**Q: My Claude support request was handed to the human team twenty minutes ago and nobody has joined the chat. Is something broken? I assumed an agent would pop in right away.**

That is how it is meant to work. Anthropic's support for Claude is asynchronous, meaning a specialist does not join you in real time. After your request reaches the team, a specialist investigates the issue and then replies in the same conversation you started.

How long that takes isn't fixed. Response times vary by your plan and by the severity of the issue. You don't need to keep the window open while you wait, because the reply appears in the support messenger and is also emailed to the address on your Claude account.